**Who actually makes the call to preserve a record outside our customer-managed key, and what rules govern it after that?**

A human reviewer makes it, with one exception. For Anthropic to preserve records under Anthropic-managed encryption rather than your customer-managed encryption key (CMEK), a human reviewer has to make an explicit decision, except in CSAM screening. Outside that exception, the preservation also follows Anthropic's [retention policy for commercial data](https://privacy.claude.com/en/articles/10023548-how-long-do-you-store-my-data).

Preservation is limited to three narrow cases: retention required by law, exigent risk of serious harm, and violations of Section D.4 of the Commercial Terms of Service or equivalent terms in your other applicable agreement with Anthropic. Each instance generates a Compliance API Activity Feed event with a reason code.